# Size limits in Claude Managed Agents, as flash cards

Claude Managed Agents is in beta (header `anthropic-beta: managed-agents-2026-04-01`). An *agent* is the stored definition made with CreateAgent. A *session* is started with CreateSession and points at an agent. Cover the answers and test yourself.

**How long can an agent's `name` be?** From 1 to 256 characters. The field is required, and so is `model`.

**Which optional text field is larger, `description` or `system`?** The `system` prompt is larger, at up to 100,000 characters. A `description` stops at 2048 characters.

**How many tools, skills and MCP servers fit on one agent?** An agent holds 256 `tools`, 500 `skills` and 20 `mcp_servers` at most.

**Can two MCP servers on an agent both be called `github`?** No. Each MCP server name has to be unique.

**What fits in an agent's `metadata`?** It takes sixteen key-value pairs at most. A key can be 64 characters long and a value 512.

**How many entries can a `predefined_agents` list hold?** Twenty. The list is optional and belongs to an enabled `workflows` or `subagents` member of a `multiagent_20261001` config. An entry is a string ID such as `"agent_abc123"`, a `{type: "agent", id, version?}` object, or `{type: "self"}`.

**What does this session budget allow?**

```json
"budget": {
  "type": "limit",
  "max_list_cost": { "amount": "2500", "currency": "USD" }
}
```

It allows $25.00 of list-priced spend. The `amount` is a string counted in cents, so it does not mean $2,500. The only currency is `USD`.

**Can a budget be attached after the session exists?** No. It goes in the CreateSession body. A session update can change or remove it later but can never add one.